**`tool_result` blocks under programmatic tool calling**

A `tool_result` block carries a tool's output back through the Claude API. With programmatic tool calling (PTC, beta `advanced-tool-use-2025-11-20`), where Claude's code invokes tools from the code execution environment, the block has the same shape for direct and programmatic calls. The Python tutorial in the Claude Cookbook dated November 24, 2025 builds it as shown below. What differs is who sees it: the model sees only the results of `direct` calls, while the results of `code_execution_20250825` calls are seen only by the code execution container.

```python
{
    "type": "tool_result",
    "tool_use_id": tool_use_id,
    "content": content,
}
```